Learning from a competitor's Etsy listing without copying it is the aim of one skill in the Claude plugin Competitor Shop Tracker for Etsy. When a seller shares a link to a competitor's listing, this skill is intended to examine that one public listing's options, details, price, tags and title and report what the seller can take from it as lessons. It goes by the name study-one-listing.